The IT coordinator at a language school wants a script that posts the weekly timetable into the teachers' Zoom channel from his own account. He is unsure what to set up first.

The partner-built Zoom plugin in anthropics/knowledge-work-plugins includes a Zoom Team Chat skill (`build-zoom-team-chat-app`) with a four-step path for the Team Chat API, which handles user-level messaging:

1. Confirm that the Team Chat API is the right choice (`concepts/api-selection.md`).
2. Get credentials through environment setup (`concepts/environment-setup.md`).
3. Implement OAuth authentication (`examples/oauth-setup.md`).
4. Send a first message (`examples/send-message.md`).

Authentication comes before sending because this API posts as a real authenticated user, through User OAuth. The skill's sending call carries a bearer token:

```javascript
await fetch('https://api.zoom.us/v2/chat/users/me/messages', {
  method: 'POST',
  headers: { 'Authorization': `Bearer ${token}` },
  body: JSON.stringify({
    message: 'Hello!',
    to_channel: 'CHANNEL_ID'
  })
});
```